**Q: My understanding is that the Pliant integration in Claude is read-only for bookkeeping, so I can view transactions but have to edit them somewhere else. Is that correct?**

No. The Claude connector for Pliant, the corporate card and spend management platform, handles edits as well as queries. On a transaction, you can comment, categorize, assign and split. In the Accounting area, you can maintain four kinds of data: suppliers, projects, categories and VAT rates. Two conditions from Pliant's Claude marketplace listing apply to this work. Changes require your approval, and Claude only accesses data that your Pliant role permits.